An investment committee member complains that the last report he read explained its forecast in two paragraphs, described its downside case as "weaker demand" and said almost nothing about who runs the company.

For those three areas, the initiating-coverage skill in Anthropic's anthropics/financial-services repository (equity-research plugin) sets word counts in its Task 5 (Report Assembly) reference.

Projection Assumptions must be 2,000-3,000 words, with product-by-product and region-by-region detail. Scenario Analysis must be 1,500-2,000 words and give specific parameters for the Bull, Base and Bear cases, meaning the optimistic, central and pessimistic outcomes. Management bios run 300-400 words each for 3-4 key executives.

The reference lists "Thin assumptions" and "Vague scenarios" among its common pitfalls, and its success criteria single out Projection Assumptions and Scenario Analysis with stars.